Juno's onboarding consists of about 50 slides of personal history that new users of the chronic illness assistant provide. Juno reported that once Claude Opus could take in that full onboarding in one pass through its large context window (the amount of text the model can process at once), next-day retention rose by 10%. Anthropic's case study on Juno says the increase was seen across 4,000 users.